**A stated test is not a settled answer**

Knowing what a worker-classification test says does not tell a lawyer how it resolves a particular proposed engagement, because some prongs (the individual elements of a test) are fact-sensitive and heavily fought over in case law. An analysis that hid this would look more certain than it is. Claude is therefore told to name such prongs openly and to flag any that call for an attorney's judgment or have generated recent litigation in the jurisdiction. The instruction appears in the notes on contested prongs in the worker-classification skill of Anthropic's claude-for-legal repository.